**Q: How do I recover when Claude Code says an MCP server may not have been saved, or may not have been removed?**

Look first, then retry. This command shows whether your change reached the disk:

```bash
claude mcp get <name>
```

If you were adding the server and it's absent, run the same add command (`claude mcp add` or `claude mcp add-json`) again. If you were removing it and it's still listed, repeat `claude mcp remove`. Where you run the check matters for a server in the `local` scope. Local scope is kept per project, so run `claude mcp get` inside the project directory that the server belongs to. Both messages mean only that Claude Code couldn't read `~/.claude.json` back to confirm the edit.